**Q: Go SDK, org invites: how do I create one and fetch it again later? Same return type?**

Yes, the return type is the same. In the Anthropic Go SDK, both calls belong to the beta service `client.Beta.Organization.Invites` and return `(*anthropic.BetaOrganizationInvite, error)`.

To create an organization invite, call `New` with a context and an `anthropic.BetaOrganizationInviteNewParams` body, which sends POST /v1/organizations/invites. To retrieve an existing invite, call `Get` with a context and the invite ID as a string, which sends GET /v1/organizations/invites/{invite_id}.

```go
// body is an anthropic.BetaOrganizationInviteNewParams
created, err := client.Beta.Organization.Invites.New(ctx, body)

// inviteID is a string
fetched, err := client.Beta.Organization.Invites.Get(ctx, inviteID)
```

Here `created` and `fetched` are both `*anthropic.BetaOrganizationInvite` values.